A new hire at a ferry-timetable service keeps a spreadsheet of Terraform resource names copied from Claude Platform guides, with guessed arguments beside each. She suspects that the list has gaps, and she can't explain why a test teardown ended in an error.

The complete reference for the Anthropic Terraform provider is on the Terraform Registry, at `https://registry.terraform.io/providers/anthropics/anthropic/latest/docs`. Each resource has a reference page there with its arguments and attributes. The provider has more resource types than the Claude Platform docs cover, and the Registry lists all of them, so it can replace the spreadsheet.

The teardown error may be a safeguard doing its job. Some of the provider's resources have deletion protection, and it is on by default. While it is on, `terraform destroy` stops with an error and does not archive or delete the protected resource.